A graduate student needs to update his committee. He asks Claude for a long progress report, skims the first lines, and is about to forward all four pages to three busy professors.

Lesson 20 of AI Fluency for Scientists (beta), a Claude Academy course, speaks to this moment. Titled "Write with AI, and stay accountable for what you send," it takes 7 minutes. It teaches that AI can help you communicate, but you are still responsible for anything you send. It also sets a standard for effort: you should not expect someone to put more time into reading something than you put into writing it.

Applied here, the student should not send a report that takes each professor longer to read than he spent on it. The claims in it are his responsibility, whoever drafted the sentences.